**Q:** I assumed that ultrareview in Claude Code could take any pull request, however huge. It just turned down my giant refactor. Is that a bug?

**A:** It's a limit, not a bug. Ultrareview, which you run with `/ultrareview`, `/code-review ultra` or `claude ultrareview`, has a size limit on what it reviews. When a diff is too large, Claude Code reports `Diff is too large for ultrareview`. When a pull request is too large, the message is `PR #<N> is too large for ultrareview`, where `<N>` is the pull request's number. Both messages tell you the same thing: the change that you submitted exceeds the size that ultrareview accepts.